Each deployment of a news-translation service gets new pod names, and the developer has been editing the access rule by hand every time Claude API logins break. The service's SPIFFE ID, its identifier from Idira Secure Workload Access, ends with the pod name.

A Workload Identity Federation rule can cover this. When the ID ends with a pod or container name, replace that part of `subject_prefix` with `*`:

```text
spiffe://prod.example.com/k8s-nodegroup/ns/my-namespace/sa/my-service-account/*
```

A `subject_prefix` ending in `*` grants access to every workload whose SPIFFE ID starts with that prefix, so the `/` before the `*` must stay. Without it, the rule above would also match `my-service-account-2`, and that workload could call the Claude API too.